Yuki's script used to list twenty colleagues by Claude token usage. After she split the results by day, the response still had twenty rows but showed only a handful of names.

The `limit` parameter of the Claude API's `GET /v1/organizations/analytics/user_usage_report` counts rows, not people. It bounds (actor × time bucket × dimension) rows, where the actor is the user, so `group_by[]` or `bucket_width` lets one user fill several rows of a page. `limit` ranges from 1 to 1000 and defaults to 20.

She can raise it and follow the pages:

```http
GET /v1/organizations/analytics/user_usage_report?starting_at=2026-06-01T00:00:00Z&ending_at=2026-06-08T00:00:00Z&bucket_width=1d&limit=1000
```

To fetch the next page, she passes the previous response's `next_page` value as `page`, an opaque cursor. This legacy report is available on a Claude Enterprise plan with an API key that has the `read:analytics` scope.